**Agent versions under `ant apply`**

`ant apply` gives a Claude Managed Agents agent a new version when its file has been edited and the command is run again. Within that same run, the Anthropic CLI (2.18.0 or later) updates whatever references the agent, such as a deployment file containing `agent: ../agents/summarizer.md`. With no arguments, the command reconciles every file that `claude-lock.json` already tracks:

```sh
# after editing agents/summarizer.md
ant apply
```